**Streaming from the Claude API with a synchronous Java client**

To read response chunks with the default, synchronous client of the Anthropic Java SDK, wrap the `createStreaming` call in try-with-resources and iterate over the events inside the block. A statement placed after `forEach` runs once no chunks remain. The resource that the block holds is a `StreamResponse<RawMessageStreamEvent>`, imported from `com.anthropic.core.http`. The `params` variable is the `MessageCreateParams` request.

```java
AnthropicClient client = AnthropicOkHttpClient.fromEnv();

try (StreamResponse<RawMessageStreamEvent> streamResponse = client.messages().createStreaming(params)) {
    streamResponse.stream().forEach(chunk -> {
        System.out.println(chunk);
    });
    System.out.println("No more chunks!");
}
```